**How to keep a task budget running across your own compaction (Python)**

Task budgets on the Claude API (beta header `task-budgets-2026-03-13`, supported models including `claude-opus-5-6`) give Claude a token countdown for an agentic loop. Client-side compaction means that your code shortens or rewrites the message history between requests, for instance by swapping early messages for a summary. The server keeps no memory of what was spent before such a rewrite, so you supply the figure through the optional `remaining` field. With it, the countdown resumes from its earlier position instead of resetting to `total`.

1. Total the token usage of all messages you have removed from the history so far. Your client tracks this number.
2. Exclude whatever you still send. Kept messages and the summary you inserted are counted by the server on its own.
3. Subtract the result from `total` and pass it as `remaining`.
4. Include that same `remaining` on every request from then on. The compacting request is only the first to carry it.

```python
client = anthropic.Anthropic()

# Tokens spent before compaction, tracked client-side
tokens_spent_so_far = 45000

output_config = {
    "effort": "high",
    "task_budget": {
        "type": "tokens",
        "total": 128000,
        "remaining": 128000 - tokens_spent_so_far,
    },
}

# messages holds the compacted history
with client.beta.messages.stream(
    model="claude-opus-5-6",
    max_tokens=128000,
    output_config=output_config,
    messages=messages,
    betas=["task-budgets-2026-03-13"],
) as stream:
    response = stream.get_final_message()
```

In this case 45,000 tokens of removed history are taken from a 128,000-token total, so `remaining` is 83,000. Reuse this `output_config` for the follow-up requests that return tool results.